**An old note in our repo says Claude's prompt caching only lets you set one cache marker per request. Still true?**

No. A Claude Messages API request can define up to 4 cache breakpoints, meaning up to 4 blocks marked with `cache_control`. Several breakpoints help when sections of a prompt change on different schedules, for instance tool definitions that rarely change alongside context that is updated daily. They also give you tighter control over exactly which content gets cached.

Watch the slot count if you also use automatic caching, the top-level `cache_control` field. Its breakpoint takes one of the 4 slots, and when 4 explicit block-level breakpoints already exist, the API returns a 400 error because none is left.